`allowed_domains` and its opposite, `blocked_domains`, are mutually exclusive on a single web tool entry in Claude Managed Agents. The first makes the listed hosts the only reachable ones; the second names hosts that are never reachable. Because `web_search` and `web_fetch` hold separate lists, the two tools may use different kinds:

```json
{
  "type": "agent_toolset_20260401",
  "configs": [
    { "type": "web_search", "name": "web_search", "enabled": true, "blocked_domains": ["ads.example.com"] },
    { "type": "web_fetch", "name": "web_fetch", "enabled": true, "allowed_domains": ["arxiv.org"] }
  ]
}
```